**Reading groups, members and roles from the Claude Admin API after upgrading**

A sync job that mirrors RBAC data needs three edits for Claude API version `2026-10-21`, because the old response fields are dropped. A group's roles, on create, list, retrieve and update, are read from `role_ids` rather than `roles`. The group ID returned when members are listed, added or removed comes from `rbac_group_id` rather than `group_id`. A role's name, on list and retrieve, is found in `display_name` rather than `name`.